A spreadsheet row marked "qualifies" is the only record a podcast-transcript summarizer has for a new media client. The product runs Claude on Amazon Bedrock, and Anthropic still has to be told who the client is and that the check was done.

Enterprise Frontier Safeguards (EFS) handles both in one beta call. The platform creates a user profile, which identifies the end customer to Anthropic, and attests that the customer is on the eligibility list it checked. In the Anthropic Python SDK:

```python
import anthropic

client = anthropic.Anthropic()

profile = client.beta.user_profiles.create(
    name="Example Co",
    policy_attestations={
        "efs_edc_20261119": {
            "type": "list",
            "eligibility_list_id": "elst_011CZkZEw1jJdr7oATSiWoB2",
        },
    },
    betas=["platform-efs-attestation-2026-11-05"],
)

print(profile.id)
```

`eligibility_list_id` takes the `elst_` ID from the eligibility check. The returned profile ID starts with `uprof_` and should be stored for the later steps. Onboarding continues only after Anthropic approves the profile.